Batch submission, model lookup, administration, compliance, and usage or cost reporting each correspond to a Claude API endpoint: Message Batches, Models, Admin, Compliance, and Usage and Cost. None of the five works on Claude Models on Google Cloud (Google managed). Agent builders face a parallel gap on that Google-operated offering, because it supports neither Claude Managed Agents nor the MCP connector, and it also excludes programmatic tool calling and Agent Skills.